**I assume I'll need my own database to save progress if I want to resume a Claude Managed Agents run later. Correct?**

You won't need one. Claude Managed Agents works in terms of events instead of request/response. A session, which is one run of an agent, is an ongoing stream of events: every model call, tool call, and result gets appended to a log that lives outside the process running the agent.

That log gives you real-time updates as events stream in, and it lets you resume any session later with no database or save-points to manage. History is preserved between interactions unless you delete the session. When a session goes idle, its container is checkpointed so that work can pick up cleanly from where it paused.